Rosalind runs a small translation business and heard that Anthropic changed the rules for consumer users back in spring 2024. She has ten minutes before a client call and wants to know what was different without reading the whole legal text first.

The Anthropic Privacy Center has a support article for this, titled "Terms of Service Updates". It summarizes the key changes to Anthropic's Consumer Terms of Service that took effect on April 15, 2024. Rosalind can skim it in a few minutes to see which topics changed.

The article is only a summary, so it does not replace the terms. Anthropic encourages users to read the updated Terms of Service in full, and Rosalind should set aside time after her call to do that for any point that matters to her.